For a monthly newsletter, Elena in internal communications wants to mention the Plugins that colleagues created in March 2026. Her script downloads the whole list from the Claude Enterprise organization and discards the rest by date.

List Plugins (`GET /v1/organizations/plugins`) in the Claude API can do the date filtering itself. It has four optional query parameters for creation time: `created_at[gt]`, `created_at[gte]`, `created_at[lt]` and `created_at[lte]`. Each takes an RFC 3339 timestamp, and they can be combined to form a range. For March, Elena pairs an inclusive lower bound with an exclusive upper bound:

```bash
curl -G https://api.anthropic.com/v1/organizations/plugins \
    --data-urlencode 'created_at[gte]=2026-03-01T00:00:00Z' \
    --data-urlencode 'created_at[lt]=2026-04-01T00:00:00Z' \
    -H 'anthropic-version: 2026-10-21' \
    -H "Authorization: Bearer $ANTHROPIC_API_KEY"
```

The endpoint is part of the Plugins API, which Claude Platform (Claude Console) organizations and organizations with HIPAA readiness enabled cannot use.